"The most expensive modernization mistakes are things a person who knows the system answers in seconds." On that reasoning, the code-modernization plugin for Claude Code has Claude put five questions, and only five, to a human. They cover what must not change, earlier modernization attempts and how they went wrong, organization-specific build machinery (a code generator, an internal package feed, a wrapper around the build tool), local restore, build and test ability along with CI duration, and scope: whole system or slice, its outside consumers, and whether breaking them is acceptable. This step is Check 0 of the `modernize-preflight` command.